**Emailing Anthropic about its bots**

Email is the channel Anthropic offers to site owners who have questions about ClaudeBot, Claude-User or Claude-SearchBot, or who believe one of these web robots may be malfunctioning. Anthropic asks that the message be sent from an email address that includes the domain it concerns. Without that, reports are difficult for Anthropic to verify.